**I've heard the Amazon Location Service plugin for Claude only handles maps and driving directions. Is that all it does?**

No, it covers more than that. The Amazon Location Service plugin, listed in the Claude plugin marketplace, provides assistance across six capability areas. The two you named are among them: interactive maps, built with MapLibre GL JS, and route calculation and optimization. The other four are places search and geocoding, geofences and device tracking, address verification, and API key management. A developer who needs to track devices or check addresses with Amazon Location Service is therefore within the plugin's scope, as is one who needs help handling API keys.